Statelessly round-tripped through the API response: that describes what happens to the result when Claude's Messages API condenses older conversation context on the server. The feature that produces these results qualifies for zero data retention, although Covered Models are subject to restrictions. It is the beta named threshold compaction, and these data handling terms apply to calls made to `/v1/messages` with `context_management`.